**Thirty starts per hour for one scheduled task**

Thirty per hour is the most that a single Claude Code cloud scheduled task accepts from three starting methods combined. For example, 20 calls to the task's API endpoint and 10 manual starts use up the whole allowance, and a further attempt fails until the reset, with no overage available. The three methods in this shared per-task count are API fires, **Run now**, and setting a one-off task to run again. The feature is in research preview.